A developer noticed that his Claude-based real-estate research agent often fetched the same listing twice, so he added a prompt line telling it to reuse earlier results. The next eval run was cheaper, and he is ready to merge.

A lower bill alone does not satisfy the mechanism gate, one of three adoption gates in an eval-driven cost-reduction search on Claude. The gate requires the predicted mechanism, the stated reason the change should save money, to appear in the measurements. An edit claimed to remove duplicate lookups must show up as fewer tool calls.

He should count tool calls in the runs before and after the edit. If the count fell, this gate passes, and he moves on to checking that quality stayed within its named band and that the saving exceeds the registered margin. If the count is unchanged, the edit is rejected.